**Worked example: reading a plain text citation from the Claude API**

Suppose an application asks Claude about two sentences of prose and wants to highlight the supporting words. Simple prose like this fits the plain text document type of the citations feature. Supplied inline in a Messages API user message, the `document` block has a `text` source:

```json
{
  "type": "document",
  "source": {
    "type": "text",
    "media_type": "text/plain",
    "data": "The grass is green. The sky is blue."
  },
  "title": "My Document",
  "context": "Context about the document that will not be cited from",
  "citations": { "enabled": true }
}
```

The API automatically breaks this text into sentence chunks. A claim about the color of the grass can carry this citation:

```json
{
  "type": "char_location",
  "cited_text": "The grass is green. ",
  "document_index": 0,
  "document_title": "My Document",
  "start_char_index": 0,
  "end_char_index": 20
}
```

The type `char_location` marks a citation of plain text. Because `start_char_index` is 0-indexed, the value 0 is the opening "T". Because `end_char_index` is exclusive, the value 20 means the passage stops after the character at position 19, the space that follows the period. The fields `document_index` and `document_title` identify which document was cited.

The application can display `cited_text` directly, since it holds the exact words being cited. That field is not counted toward output tokens, and the same holds for the `page_location` citations that PDF documents produce. Inline text is one of two ways to supply a plain text document; the other is a reference by `file_id` to a Files API upload.